**Decision guide: which Claude Cowork feature fits your hiring need?**

Claude Cowork has several features that touch hiring work. Match your situation to one of the cases below.

**You want prebuilt HR workflows.** Add the Human Resources plugin. Its 9 skills span recruiting, onboarding, performance reviews, comp analysis, and org health reporting. One of them, `/recruiting-pipeline`, conducts the hiring-manager intake, the interview that leads to a role spec.

**The role spec is approved and you need the public-facing text.** Choose `/interview-prep` from the same plugin. Its listed purpose is to draft the external job description, using an approved role spec as the starting material.

**You open roles regularly.** Create a Cowork project from the parent Hiring folder, the one that contains a subfolder for each role. Templates and instructions then stay attached.

**The stock skill doesn't reflect how your team hires.** Either edit the plugin skill with your own practices and expertise or turn the current task into a new skill. One prompt covers both options:

```
Make what we've done in this task so far into a skill, or edit the /recruiting-pipeline skill with my feedback.
```

**You want the intake waiting once headcount is approved.** Set up a scheduled task, either by typing `/schedule` in the prompt or by opening Scheduled in the Cowork sidebar:

```
/schedule Weekdays at 9am, check Hiring for any new subfolder, run /recruiting-pipeline in each one, and save the intake transcript and finished role spec there.
```

With this task active, a new role folder under Hiring is what causes the intake to start, picked up at the weekday 9am check.